Responding to a Safety Case takes permission to create files, and only one folder of your customer-owned bucket should allow that. In the Enterprise Frontier Safeguards (EFS) beta, the bucket's Safety Case files sit under a folder named after your Anthropic organization ID. A case has the path `<organization ID>/review-cases/<id>.json`, while a response has the path `<organization ID>/review-responses/<case_id>.json`. The folder to open for create access, and to limit it to, is `review-responses/`.